**Q: How does the legal-builder-hub interview decide whether to start over, resume, or skip?**

It reads `~/.claude/plugins/config/claude-for-legal/legal-builder-hub/CLAUDE.md` and acts on what it finds. The cold-start check in this plugin, from Anthropic's anthropics/claude-for-legal repository, covers four states:

- If the file does not exist, Claude starts the interview.
- If it contains a `<!-- SETUP PAUSED AT: -->` comment, Claude greets the user and offers to resume from that section.
- If it has `[PLACEHOLDER]` markers but no pause comment, the template was never completed, so Claude offers to start fresh or resume where the placeholders begin.
- If it is populated, with no placeholders and no pause comment, the plugin is already configured and Claude skips the interview unless `--redo` is given.